A junior developer's report prints "0 files matched" directly above a screen full of matching lines. He decides he needs a separate parser for each kind of search.

One parser is enough. In the Claude Agent SDK for Python, the `Grep` regular-expression search tool returns the same dict shape in every output mode. The `mode` key names the mode used, and which optional keys appear depends on the `output_mode` input.

- `numFiles` is always 0 in `"content"` mode, which explains his report.
- `filenames` is filled only in `"files_with_matches"` mode and is empty in the others.
- `content` holds matching lines in `"content"` mode and per-file counts in `"count"` mode.

```python
def show(output: dict) -> str:
    if output.get("mode") == "files_with_matches":
        return "\n".join(output["filenames"])
    return output.get("content") or ""
```